The test suite for a pottery studio's kiln-scheduling bot should fail loudly whenever someone's code rewrites conversation history. The kiosk in the studio, running Claude Haiku 5.5, should keep answering even if that bug slips through. The developer was about to write a custom catch-and-strip routine.

The Claude API has a setting for this choice: `prefix_mismatch_behavior`. On models with preserved thinking, such as Claude Haiku 5.5, a thinking block sent back from an earlier turn fails the prefix check when the `system` prompt, `tools` or an earlier message has changed. The setting selects what follows: either the request gets a 400 error, or the API drops the failing blocks.

The error outcome suits the tests, and the drop outcome keeps the kiosk from hitting that error. Dropping thinking has a cost, though, so the kiosk should watch `input_transformations` in responses, which lists dropped blocks.